After a first modern request draws a `400`, a Model Context Protocol (MCP) client that supports both eras of Streamable HTTP (as described in revision 2026-07-28) has two paths. A recognized modern JSON-RPC error in the body shows that the server speaks a modern version, so the right move is to fix the request or try again with one of the `supported` versions the server advertised. An empty body, or anything that is not such an error, sends the client to the legacy version for all later requests, beginning with the `initialize` handshake.